**Decision guide: which Slack conversations suit Claude Code?**

Anthropic's case for connecting Claude Code to Slack, announced on December 8, 2025 as a beta research preview, was that bug reports, feature requests and engineering discussion, the critical context around engineering work, often live in Slack. The company named three uses, and each matches a recognizable kind of conversation.

- **Someone has just reported a bug.** This is bug investigation and fixes. Ask Claude to investigate and fix the bug as soon as it is reported.
- **The team has given feedback that calls for a modest change.** Anthropic calls this quick code reviews and modifications. Claude can implement a small feature or refactor code based on that feedback.
- **The discussion holds crucial clues about a problem.** This is collaborative debugging. Where teammates have supplied error reproductions or user reports, Claude can use that information to inform how it debugs.

**Automatic or manual routing?**

Once a conversation fits, the request reaches Claude Code in one of two ways, both through the Claude app for Slack. In the automatic path, a user mentions @Claude and Claude reviews the message to decide whether it is a coding task. A message judged to be one causes a new Claude Code session to be created with no further step. In the manual path, the user tells Claude to handle the request as a coding task.